The filesystem lists of Anthropic Sandbox Runtime (srt) rank on Windows as they do on the other platforms. Access control entries (ACEs) set on an object come before the ones it inherits, so an `allowRead` beneath a `denyRead` directory is readable. An `allowWrite` at or beneath a `denyWrite` path grants `READ|EXECUTE` only. An `allowRead` or `allowWrite` at or beneath a `credentials.files` entry grants nothing. A deny that one command brings in its `customConfig` ranks the same way against the session's grants.